# A conversation about stale data in a Claude Enterprise warehouse

Priya maintains the loaders. Tomás reads the tables they fill.

**Tomás:** The November 2026 cost total I pulled today is higher than the one in our table. Which is right?

**Priya:** Today's. On December 22, 2026, Claude Enterprise cost and usage reports started showing some costs during the month instead of after it closes. Those aren't new charges, but November and December 2026 totals can exceed what we saved earlier. I'm requesting both months again and replacing our rows.

**Tomás:** Then why did the reload crash?

**Priya:** Our schema forbids nulls. The same release allowed `null` in `model`, `product`, and `context_window` for data from November 1, 2026 (UTC). We read the Usage and Cost Analytics API, but the Claude Enterprise Analytics API behaves the same way, so both loaders have to accept those values.

**Tomás:** The chat export is short a few generated files as well. Same cause?

**Priya:** No, that was a bug in the Compliance API. Until December 11, 2026, its generated-file download and metadata endpoints rejected IDs that start with `claude_file_`, returning a 400 `Invalid claude_gen_file_id format` error. An export could miss files that way. Anthropic reported on December 28, 2026 that the endpoints accept every ID in a chat message's `generated_files` array.

**Tomás:** So the exporter needs a patch?

**Priya:** It doesn't. An integration that sends those IDs to the file endpoints stays as it is. We only have to recover what was skipped. Where we logged the rejected IDs, I'll retry them. For the runs where we didn't keep the IDs, I'll export the chats again and download the files we're missing.